The 2026 Agentic Coding Trends Report from Anthropic sets out what organizations will need in order to coordinate multiple coding agents. On the skills side, it names task decomposition, agent specialization and coordination protocols. On the tooling side, it calls for development environments that show the status of multiple concurrent agent sessions, and for version control workflows that handle contributions generated by several agents simultaneously.